A `while` loop has grown unwieldy in the TypeScript backend of a comic-convention guide. It calls Claude, performs the requested browser action, sends back the outcome and repeats until Claude finishes reading an exhibitor page.

That cycle is the agentic loop, and the SDK's tool runner can run it. With the browser toolset, in beta in the Python and TypeScript SDKs, create the runner with `model`, `max_tokens`, `tools` and `messages`, then iterate it. Below, `client` is `new Anthropic()` and `browser` is a provider's driver, the object that operates the browser.

```typescript
const runner = client.beta.messages.toolRunner({
  model: "claude-opus-5-6",
  max_tokens: 1024,
  tools: [browser],
  messages: [{ role: "user", content: "Open example.com and tell me its heading." }]
});
for await (const message of runner) {
  console.log(message);
}
```

Python's equivalent is `for message in runner:`. The runner never closes the toolset, so call `await browser.close()` when done.